**Settings that vanished from a managed Mac after an update**

If retention periods or other Claude Desktop settings stopped applying on a Mac after an update, check where they were configured. A user-level configuration profile is ignored when the same Mac also has a machine (computer-level) profile. The diagnostic report shows which settings were lost this way. This behavior arrived as a breaking macOS change in Claude Desktop v6.6395.0, released 2026-11-17, and the way to avoid it was to move the needed settings to the machine profile ahead of the update.